# Decision guide: does an MCP proposal belong to the Tasks and Events Working Group?

Several Model Context Protocol (MCP) community groups work near asynchronous execution and notifications. These questions show whether the Tasks and Events Working Group (WG) owns an idea.

**Is it about the Tasks extension?** If so, it belongs to this WG. The group is chartered to stabilize `io.modelcontextprotocol/tasks` and promote it into the core protocol, so implementation feedback, ambiguities and proposed lifecycle changes all fit.

**Does it change the transport wire format or the session model?** Those belong to the Transports WG. The Tasks and Events WG does coordinate with that group on transport-specific delivery behavior. Delivery and ordering guarantees rest on what a transport can do, and callback semantics have to stay coherent across stdio, Streamable HTTP and future transports.

**Does it evaluate an agent-backed use case or a possible Agents Extension?** Take it to the Agents IG. Agent-as-tool, remote-agent and supervisor/sub-agent patterns rely on Tasks and on task completion notifications, so the two groups divide the work: the Agents IG supplies use cases and requirements, and the Tasks and Events WG owns the protocol surface.

**Is it general-purpose pub/sub infrastructure?** Anything beyond what the MCP protocol requires is outside this WG's scope.

**Does it modify an existing notification primitive?** Primitives such as `notifications/resources/updated` and `notifications/tools/list_changed` are out of scope when the modification is unrelated to proactive server-initiated delivery.